Cutover day is approaching for a podcast network's show-notes agent, which will start calling models through an in-house relay. The developer needs a checklist for the relay team before the self-hosted Claude Managed Agents servers restart.

A model gateway, the relay that you run, has to be configured in three areas first:

* **Thinking:** In Claude API requests, it forwards the entire `anthropic-beta` header and the `thinking.block_binding` request field. These let models keep their earlier thinking.
* **Streaming:** It relays streamed replies as they arrive. Long replies can fail if it doesn't.
* **Caching:** It adds no `cache_control` breakpoints when the server stays on the default provider, and no more than one when `inference.provider` is `gateway`. Beyond those limits, some turns can fail.

The restart comes after all three items are done.